A catering company's order assistant asks Claude eight small questions in sequence for each booking: one for headcount, one for allergies, one for delivery, and so on. Every answer is short, yet bookings crawl. The approximate time of a Claude API task shows why:

task time = calls × time to first token + output tokens ÷ output speed + everything else

Time to first token is the delay between sending a request and the start of the response, and the task pays it once per call. If the developer's logs show 1.5 seconds, eight calls spend 12 seconds on it and four calls spend 6. Making fewer calls and shortening the time to first token are two of the five ways to shorten a task. The equation is only first-order, so she times the merged version beside the current one and confirms on her eval that answers held.